# Establishing which CAs an MCP tunnel still depends on

An MCP tunnel in Claude Enterprise lists its certificate authorities (CAs) under **Certificates** on the tunnel's page. Revoking one takes effect at once: any install still using that CA sees its requests fail until an Owner adds the CA again or you replace it. Revocation therefore begins with an in-use list of CA fingerprints. For research preview tunnels, the procedure applies from release 3.0.0.

The list starts with the printed fingerprint of every install. Stopped installs count, and so do installs that share a cluster or host. On Helm, use each install's own name and cluster context; on Docker Compose, use its own deployment directory. An added host relies on its first host's CA.

Printed fingerprints can be incomplete, since a proxy may be using an old CA that the command doesn't show. The old fingerprint from your records joins the list in two cases. In the first, a CA replacement failed or is unfinished, or a CA was lost, and some proxy might still serve the old server certificate. In the second, an install that has ever connected prints nothing, or prints a fingerprint absent from **Certificates**. Without a record, revoke nothing and contact your Anthropic account team.

A rollback creates the opposite gap. After returning to the old CA, list the new CA too if any proxy, an added host's included, might still serve its certificate. Finishing the return on each host first is the alternative.

Two conditions then gate revocation. No replacement may be under way, though one that stopped at the limit of two CAs doesn't count. Each install must also pass a tool call test on the CA that stays. Installs with a revoked or expired CA, or that serve no requests, skip the test, but their CAs remain listed.